For a seminar, a graduate student needs a background report that draws on several web sources, and his instructor expects references in APA style. He would like the citations formatted from the start.

The Tavily plugin for Claude Code includes a research skill suited to this. Its marketplace listing says the plugin runs comprehensive AI-powered research that synthesizes multiple sources into cited reports. The citation format is configurable, with four options: numbered, MLA, APA and Chicago. APA is on that list, so his requirement is covered, and a classmate who has to use Chicago or MLA is covered as well. He can start the research with the `/tavily-research` command, or ask Claude in ordinary language to research his topic and cite its sources.